A planetarium's companion app sends a visitor's quick reaction and the next question as two pieces of one message. Chats grow long, and the developer is unsure which pieces to flag so that the history is not reprocessed on every turn.

The multi-turn prompt caching pattern in the Claude Messages API uses two explicit breakpoints, which are `cache_control` markers ending a cached prefix. One goes on the long system prompt block. The other goes on the final text block of the newest user message. Earlier turns, and earlier blocks in that message, carry none. In Python:

```python
import anthropic

client = anthropic.Anthropic()

response = client.messages.create(
    model="claude-opus-5-6",
    max_tokens=1024,
    system=[{
        "type": "text",
        "text": "...long system prompt",
        "cache_control": {"type": "ephemeral"},
    }],
    messages=[
        {"role": "user", "content": [{"type": "text", "text": "How many planets orbit the Sun?"}]},
        {"role": "assistant", "content": "Eight planets orbit the Sun."},
        {"role": "user", "content": [
            {"type": "text", "text": "Good to know."},
            {
                "type": "text",
                "text": "Tell me more about Mars.",
                "cache_control": {"type": "ephemeral"},
            },
        ]},
    ],
)
```

Blocks marked on an earlier turn are still read from the cache, and refreshed, by a request within 5 minutes.